Saving input tokens with the Claude API's browser use tool often means reading a page's accessibility tree before taking a screenshot. For a typical page the tree is frequently cheaper, and it arrives with tags like `[ref_2]` that are ready to use as targets. A screenshot wins when the question concerns images, visual layout or rendering state. On a large page the read can be narrowed further, either with `filter: "interactive"` or by naming a container element. The member that does this is `read_page`, shown here with input for a container's subtree:

```json
{ "ref": "ref_2" }
```